Zoom Video SDK accounts get their API rate limits from their plan, according to the Zoom plugin's rate-limits reference in Anthropic's knowledge-work-plugins repository. The Pay As You Go plan, which is deprecated, uses Pro limits, and so does the Annual Prepay Monthly Usage plan. All other Video SDK plans use Business+ limits. Pro and Business+ are Zoom's rate-limit tiers by account type.